`$ref` and other JSON Schema reference keywords are rejected by the Claude Managed Agents (beta) API wherever they occur in a custom tool's `input_schema`, nested or top level. Generators such as Pydantic can factor schemas into `$defs`, so an MCP tool built that way needs its schemas inlined before you declare it. A property written as `{ "$ref": "#/$defs/Address" }` is replaced by the definition itself:

```json
{
  "type": "object",
  "properties": {
    "address": {
      "type": "object",
      "properties": {
        "city": { "type": "string" }
      }
    }
  }
}
```